`/dd-prep`, the diligence meeting and expert call preparation command in the private-equity plugin of Anthropic's anthropics/financial-services repository, handles its inputs in one of two ways. When the user provides details, Claude is told to use them. When the user does not, Claude is told to ask for the company, the meeting type, and the topic focus. The command's wording is:

```
If details are provided, use them. Otherwise ask for the company, meeting type (management presentation, expert call, customer reference), and topic focus.
```